**Checklist for a call that is mid-flight when compaction lands**

An agent on the Claude Messages API receives a `compaction` block while one of its async tool calls has not returned. If its conversation runs on a message thread (beta, `message-threads-2026-08-12`) with threshold compaction in the single form threads permit, build the following request this way:

- Remove the `thread` field.
- Send the whole conversation, retaining the messages that precede the block.
- Pass the block back after those messages.
- Do not remove the compaction edit, `compact_20260112`.